**SSO and TLS are both done for our self-hosted Claude Managed Agents server. Is anything left on the identity provider side before browser login works?**

Two settings remain, both for the application you registered for the terminal login, because the server's web console signs people in through that application.

First, add your server's HTTPS address as a second redirect URI of that application, and include the trailing slash:

```
https://cma.example.com/
```

Second, allow the server's origin for cross-origin (CORS) requests. The origin is written without the slash:

```
https://cma.example.com
```

Replace `cma.example.com` with your own server's hostname in both values. Afterward, open the console in a browser and sign in to check the setup.